**Is allowing port 443 enough when our proxy decrypts the Claude Enterprise MCP tunnel client's connections? I figured it's ordinary HTTPS.**

An open port isn't enough, because the tunnel client uses WebSocket to reach `elm.relay.anthropic.com` and `maple.relay.anthropic.com`. A forward proxy that inspects traffic to those hostnames must allow the WebSocket upgrade over HTTP/1.1. It also has to pass two kinds of headers through unchanged: `Authorization`, and the headers matching `X-Relay-*`. Review any rule that rewrites or removes headers, and exclude these.

Separate requirements cover the messages: binary messages up to 128 KiB must be allowed, and each binary message, ping, and pong must be forwarded with no added delay. Keep in mind that inspecting all connections lets the proxy read both tokens and send its own requests to your MCP servers.